**Q: We need a brand-new data processing agreement. I figured `/privacy-legal:dpa-review` could write one from a blank page. Can it?**

No. The `dpa-review` skill in the privacy-legal plugin of Anthropic's claude-for-legal repository does not draft a Data Processing Agreement (DPA) from scratch. Its job is to review a DPA against your team's playbook and produce a review memo with redlines, as in this invocation:

```
/privacy-legal:dpa-review customer-dpa.pdf
```

If the answer is "use our template," the skill tells Claude to pull the team's own template from the seed docs path in the config CLAUDE.md. The DPA template is one of three seed documents that the plugin reads during its first-run interview.